**`safeguards_storage` under zero data retention**

`safeguards_storage`, the `inference_data_privacy` sub-field for data retained by Anthropic's safeguards systems, has special effects for Claude API organizations with zero data retention. Setting a Workspace's value to `none` turns retention off and detaches the External Storage attached to this field. Changing the value to `external` turns retention on. Changing it to `internal` must be done in the Console. The field is part of the beta Workspace API and requires `efs-2026-10-01` in the `anthropic-beta` header.

```json
{
  "inference_data_privacy": {
    "safeguards_storage": {"type": "none"}
  }
}
```